**Troubleshooting: a compaction pause arrives with no summary**

*Applies to:* threshold compaction in the Claude Messages API (beta header `compact-2026-01-12`) with `pause_after_compaction` set to `true` on the `compact_20260112` edit. Threshold compaction summarizes older context into a `compaction` block when input tokens reach a set threshold.

**Symptom.** The request paused, but the `compaction` block has no summary text.

**Explanation.** With pausing enabled, the API stops whether or not a summary was written. An empty block looks different in each SDK:

| Environment | Empty `content` value |
| --- | --- |
| API JSON | `null` |
| Python | `None` |
| Ruby | `nil` |
| Java | `Optional.empty()` |
| Go | `""` |

C# and Go name the field `Content`.

**First check: the stop reason.** A value of `refusal` means that safeguards blocked the summary. Read `stop_details` for the policy category, bearing in mind that there may not be one. The field is `stopDetails` in Java and PHP, and `StopDetails` in C# and Go.

**Second check: the output limit.** The request's `max_tokens` also caps the summary, and a limit that is too low can leave it cut off or missing without any error. Claude Opus 5.6 needs at least 16,000.

**Fix.** Continue with the original messages. Whether the summary is simply absent or was blocked, there is no condensed version to stand in for the history.

**Related symptom.** The application handles most pauses but sometimes ignores one. The likely cause is a test of `stop_reason == "compaction"` alone, which matches the ordinary pause and overlooks the blocked one. Checking for the presence of the `compaction` block catches both kinds.